**From a question to a printed answer, with reasoning in between**

To have Claude Opus 5.6 work through a bug and then show the user just its conclusion, a Python program needs a client, one Messages API call and a filter. The filter matters because a thinking block, which represents Claude's reasoning, may sit ahead of the reply in `response.content`. The argument that requests the reasoning is `thinking={"type": "adaptive"}`.

```python
client = anthropic.Anthropic()

prompt = "Why might a loop over a list skip items when I remove them?"

response = client.messages.create(
    model="claude-opus-5-6",
    max_tokens=16000,
    thinking={"type": "adaptive"},
    messages=[{"role": "user", "content": prompt}],
)

for block in response.content:
    if block.type == "text":
        print(block.text)
```